**CUDA version mismatch in scvi-tools environments**

A CUDA version mismatch is an incompatibility between PyTorch and the CUDA version on the machine. The scvi-tools environment setup reference in the bio-research plugin (GitHub repository anthropics/knowledge-work-plugins) lists it as a known compatibility issue whose affected versions are "Any", so it is not tied to a particular release. Its stated solution is to reinstall PyTorch for the installed CUDA version. For CUDA 12.1, the reference's install command is:

```bash
pip install torch --index-url https://download.pytorch.org/whl/cu121
```